Code that parses a page of a Claude Tag Bundle's allowed and blocked hosts has two things to read: the entries themselves, ordered newest first, and a cursor that is a string while more pages remain and null at the end. The beta List Bundle Domains endpoint of the Claude API puts the entries in `data`, typed as an array of `BetaClaudeTagBundleDomain`, and the cursor in `next_page`.